An admin at a media company has built every policy for Claude Desktop on 3P (Claude Desktop on a third-party cloud provider) in the web-based Enterprise Admin Console. She assumes laptops are now bound to those policies and asks a colleague whether anything is missing.

One piece is. The console alone doesn't keep a device on the organization's settings. To enforce them, she also deploys `forceLoginOrgUUID` in a machine-level managed profile.

The contents of that key need care, because it limits which organizations users can sign in to in Claude Desktop. It should list the Enterprise Admin Console organization plus every other organization users still need during the overlap period, when Claude Enterprise and Claude Desktop on 3P run side by side. After deploying it, she checks on a test device which settings users can still change.